Mei assembles her tool's response by hand so she controls the wording the model sees. She still wants the apps that connect to her server to know in advance which fields come back, and she is unsure what to write after the arrow in her Python function signature.

In the Model Context Protocol (MCP) Python SDK, 2.4.0 or higher, the answer is a two-part return annotation:

```python
class Forecast(BaseModel):
    latitude: float = Field(description="Latitude the forecast is for")
    longitude: float = Field(description="Longitude the forecast is for")

@mcp.tool(title="Get Weather Forecast")
async def get_forecast(latitude: float, longitude: float) -> Annotated[CallToolResult, Forecast]:
    ...
```

`Annotated[CallToolResult, Forecast]` tells the SDK two things. The first part says the tool constructs its own `CallToolResult`, the object holding text `content` and JSON `structured_content`. The second part says the Pydantic model `Forecast` describes that structured content. The SDK turns the model into the tool's output schema, which tells clients what shape of data to expect.